Keeping your organization reachable in Claude Desktop, when another Claude Enterprise organization blocks other accounts, takes action from that organization's administrators. Start by copying your organization's ID: in the Enterprise Admin Console, open the **Connection** page and take **Value** under **Desktop sign-in**. Send it to them. If their organization has no admin console, they go to **Organization settings > Organization and access** and look under **Security**. In either case, they add your ID to their **Allowed organizations** list.